Each chapter review in a novel-editing app sends the full manuscript, cached, to `claude-opus-5-5`. When a thriller scene gets refused, the developer's handler resends the request to another Claude model, and the bill shows the manuscript cached all over again.

Fallback credit, a beta on Claude Platform, is built for this case. It lets a request that one model refused be retried on another model without paying to cache the conversation twice. Enable it on the first request:

```text
anthropic-beta: fallback-credit-2026-07-01
```

A refusal can then carry a credit token. Send it on the retry within 5 minutes, with the same betas and a permitted fallback model. The token can be `null`, most commonly because the request read nothing from the cache. When the credit is redeemed, only the part that the first model read from its cache is credited.